**Steadybit connector: discovering systems**

The Steadybit connector offers Claude a set of discovery capabilities on the Steadybit chaos engineering platform. Claude can browse environments, teams and services. It can search targets, meaning hosts, containers, Kubernetes workloads and cloud resources, using Steadybit's query language, and it can inspect the attributes of those targets. The connector also shows which chaos actions the user's teams are allowed to use.